# Side by side: where an AWS workload gets its identity token for Claude

Before an AWS workload can use Workload Identity Federation (WIF) with the Claude API, it needs a signed OIDC identity token to exchange. AWS offers two origins for that token.

| | STS web identity token | EKS projected token |
|---|---|---|
| Origin | A call to STS `GetWebIdentityToken` | A file on disk, with no STS call |
| Runs on | Lambda, EC2, ECS and EKS | Inside a pod only |
| AWS configuration | Longer | Two steps fewer than STS |
| Audience | `https://api.anthropic.com` | `https://api.anthropic.com` |
| Where the audience is set | As an argument of `GetWebIdentityToken` | In `audience` of the `serviceAccountToken` projection, which sets `aud` |

STS is the recommended route. The projected route adds two requirements to the general WIF prerequisites: an EKS cluster with an IAM OIDC provider enabled, and `kubectl` access to it. Its mechanism is the one behind WIF with Kubernetes, where the cluster natively places an OIDC-compatible token in the pod and the Anthropic SDK reads it from a file path.

On the STS route, the application hands the token to the Anthropic SDK through a federation option whose name depends on the language:

| SDK | Option |
|---|---|
| Python | `identity_token_provider` |
| TypeScript | `identityTokenProvider` |
| Go | `option.WithFederationTokenProvider()` |
| Java | `IdentityTokenConfig` |
| C# | `IdentityTokenProvider` |
| PHP | `identityProvider` |
| Rust | `.identity_token()` |

Wherever the option accepts a token provider, the SDK goes back to STS every time it refreshes. A Go service on ECS therefore uses STS with `option.WithFederationTokenProvider()`, since the file route is unavailable outside a pod. The same service deployed to EKS could use either column.